**Q: I keep typing file names by hand into Claude's prompt in VS Code. Is there a faster way to point it at the code I've highlighted?**

Use the Insert @-Mention Reference command in the Claude Code VS Code extension. Select the code in your file, then press `Option+K` on Mac or `Alt+K` on Windows and Linux. The extension adds a reference to the current file and your selection to the prompt, so you don't have to type it out.

The command requires the editor to be focused. If your cursor is sitting in Claude's prompt box, click back into the file before pressing the keys. You can also toggle focus between the editor and Claude with the extension's Focus Input command.